**What comes back after creating an environment? Different response shapes for cloud and self-hosted?**

One resource serves both. The Claude API's beta endpoint `POST /v1/environments` returns a `BetaEnvironment` object, which is unified across cloud and self-hosted environments. Its `type` is always `"environment"`, and its `id` looks like `env_...`, for example `env_011CZkZ9X2dpNyB7HsEFoRfW`. The object also includes `name`, `description` (null when none was set), `metadata` and `config`, along with timestamp fields. `scope` is optional in the response, so code that reads it should allow for its absence. To tell the two kinds apart, look inside `config`, whose `type` is either `"cloud"` or `"self_hosted"`.